To bind a Claude API Workload Identity Federation rule to one specific Google service account, match the account's whole numeric unique ID rather than its first few digits. Prefix matching through `subject_prefix` should never be applied to Google tokens, because the ID is opaque and has no stable prefix. The complete value, for example `"104892101234567890123"`, belongs in `claims.sub` within the federation rule's `match` block, as in `"claims": { "sub": "104892101234567890123" }`.